**I'm new to the Claude API and someone told me to "batch" my requests. What does the overall process look like?**

They mean a Message Batch, a way to send many requests to Claude together when the replies aren't needed right away. The process has three steps.

1. Send all of the requests in a single call. In the Python SDK, that call is `client.messages.batches.create()`.
2. Collect the results after Claude finishes. You check the batch's status with `client.messages.batches.retrieve()` and fetch the results with `client.messages.batches.results()` once it has ended.
3. Look at which requests succeeded and which failed, then send the failed ones again by putting them in a new batch. Some failed requests need fixing first, such as those with an `invalid_request_error`.